A junior equity analyst has three years of a manufacturer's accounts and wants to judge whether the company is profitable, can pay its bills and is fairly priced. She would like Claude to handle that work in a repeatable way and looks for an existing example to start from.

Anthropic's claude-cookbooks repository on GitHub has one. The custom skill analyzing-financial-statements lives at `skills/custom_skills/analyzing-financial-statements/SKILL.md` and carries the title "Financial Ratio Calculator Skill". A skill is an organized package of instructions, executable code and resources that gives Claude a specialized capability. This one computes key financial ratios and metrics from financial statement data for investment analysis, and its stated purpose matches her questions: evaluating a company's performance, profitability, liquidity and valuation.